A skeptical mobile developer has used tools whose suggestions everyone on the team ignored, and she asks how often programmers actually apply what an automated reviewer proposes. For CodeRabbit, the AI-powered code review platform built on Claude, there is a published number. In Anthropic's case study, CodeRabbit reported a 70% implementation rate for its AI-powered fixes, meaning that seven in ten of them were implemented. The figure addresses her doubt directly because it concerns fixes put into practice and not merely fixes suggested. It is CodeRabbit's own reported rate, and she should quote it to her team that way. The same case study notes that CodeRabbit offers one-click fixes, which it says enable rapid decision-making and faster bug resolution.